Excluded refusal categories are the ones that server-side fallback never retries, so a request refused in such a category stays refused. Server-side fallback is the Claude API beta that reruns refused requests on another model. A second category-related gap affects this setting:

```json
{ "fallbacks": "default" }
```

Here the refusal's category might have no recommended model that the caller can access. If the requested model has permitted fallback models, try listing them by name in `fallbacks` in place of `"default"`.